A backend developer at a travel startup is sketching his own table of past inputs, hoping to spare Claude from repeating itself when the same destination guide is sent again with new questions. The work he wants to save, however, happens inside Claude.

Claude's prompt caching already has this shape. The cache acts like a lookup table: one side holds a piece of input content, and the other holds the work done on it. That work is the tokenizing (breaking text into smaller units), the embeddings (mathematical representations of each token) and the context added from surrounding text. When the same content appears again, Claude reuses the saved work and goes on to generate its output.

The lookup depends on exact matches, so he should send the guide unchanged. The cache is temporary too, lasting 5 minutes according to the Claude Academy course on Google Cloud's Vertex AI.